**Q: My custom tool on the Claude Messages API kicks off a long job. Is there a way to reply to the tool call now and hand over the real output later?**

Yes. The Messages API feature for this is called async tools. When Claude calls your slow tool, your application answers the call right away with a placeholder result marked as running, and Claude keeps working. Once the job completes, your application sends the tool's actual result for that same call. You mark the immediate answer by setting `status` to `"running"` on the `tool_result` block. You also declare a wait tool in `tools`, which Claude calls when it has nothing else to do or say until the result arrives.